`failure-modes.md` is a reference file in clinical-note-extract, a skill in the healthcare plugin of Anthropic's GitHub repository anthropics/healthcare that extracts structured fields from clinical notes. The file catalogs eight failure modes and pairs each with the rule that prevents it. It states that every worker rule in `rules.md`, along with the orchestrator's completion report in `SKILL.md`, exists because the failure it prevents was observed and measured in real chart-abstraction work at academic medical centers.